A cinema chain's change ticket for a second showtime-tools machine has a blank field labeled "proof that it works." The developer has seen Claude answer a showtime question, but can't say which machine handled it.

With several installs of an MCP (Model Context Protocol) tunnel in Claude Enterprise, any connected tunnel client can receive a request. A good answer may have gone through the older install, so the evidence has to come from the new Docker Compose host itself.

After running `docker compose up -d` there, she checks the connection. She then tests the tunnel with a tool call, and repeats the test until the `mcp-proxy` log of this particular host shows `request completed` with status `200` or `202`. That log entry is what she records in the ticket.